**Where to begin with a new agent API**

Sofia, a junior developer, has been asked to prototype on Claude Managed Agents. She has a dozen example pages open and no idea which comes first, and the advanced ones assume she can already get an agent running.

The entry point in the Claude Cookbook is "Managed Agents tutorial: iterate on a failing test suite", published in April 2026. It teaches the Claude Managed Agents API through a small, checkable job: getting an agent to fix three planted bugs in a `calc.py` package. Along the way it walks through creating an agent, an environment and a session. It also covers file mounts, which make files available to the agent, and the streaming event loop, where her code reads events as the session runs. Sofia should complete this tutorial first and then return to the advanced recipes.